`log_keys`, the array returned by `GET /v1/compliance/transparency_log/keys`, lists the signing keys of the Access Transparency transparency log (beta, Compliance API). The ML-DSA-65 key shows up in it only once that key starts signing. Signing begins on February 5, 2027: checkpoints served from then on, each a signed commitment to the log's entries, have one ECDSA signature and one ML-DSA-65 signature. Checkpoints from before that date have the ECDSA signature alone.